The file `absent-is-not-zero.md` in Anthropic's Claude for Manufacturing plugin shows how to report a stale export, one that has stopped refreshing, with a made-up example: "The inspection export last refreshed on 14 August, nineteen days ago. Every quality figure below is as of that date. Worth checking whether that scheduled job is still running." The wording gives the last refresh date and its age, dates the figures, and suggests a check, so the reader knows exactly how much to trust the numbers.